**Q: Should our child safety program keep logs? And can we treat Anthropic's child safety guidance for developers as our legal checklist?**

On logs, Anthropic suggests that developers consider incorporating logging as they build their program, for the purposes of transparency reporting. On the legal question, the answer is no. Anthropic's child safety guidance for developers is provided for informational purposes only. It does not constitute legal advice, and it is not an endorsement by Anthropic, which matters when you read about the outside organizations and services that it mentions. Consult your own legal counsel regarding your specific obligations.